The Scale stage, in Anthropic's guide "The Founder's Playbook: Building an AI-Native Startup," comes after the Idea, MVP (minimum viable product) and Launch stages. It is the phase in which the founder's role re-centers from builder to public-facing executive. The product remains central, but the founder's own daily work becomes increasingly about the company itself. New activities such as analyst briefings and IPO (initial public offering) roadshows claim attention, even as the founder strives to maintain the startup's lean, AI-centered structural advantage.